**Annotated terminal log: getting a Compose stack down to PostgreSQL alone**

An operator of self-hosted Claude Managed Agents on Docker Compose is about to restore a backup. Her stack has an egress Compose file and a custom project name, `agents-prod`. She opens one terminal and uses it for every `docker compose` command in the restore.

```bash
unset ANTHROPIC_BASE_URL ANTHROPIC_API_KEY ANTHROPIC_AUTH_TOKEN
```

She sometimes exports a personal key in this shell. Compose would hand any of these three values to the server, and the server would use them for model calls.

```bash
export COMPOSE_FILE=docker-compose.yml:docker-compose.egress.yml
export COMPOSE_PROJECT_NAME=agents-prod
```

Because the stack uses an extra file, the list must name every file, `docker-compose.yml` included. Had the stack contained a `docker-compose.override.yml`, it would belong in the list as well. The second export is needed only for stacks with a custom project name.

```bash
unset CMA_SANDBOX_WORKSPACE_KEEP
```

Idle cleanup must be off for a restore, and a value for this variable in the terminal can switch it back on. She clears it before stopping the stack.

```bash
docker compose down
```

This runs in whichever Compose directory last started the stack. For her, that is the new release's directory. After a failed redeploy, it would be the old one.

She then changes to the old Compose directory, where she stays for the remainder of the restore, and starts only the database:

```bash
docker compose up -d --wait postgres
```